**Claude streamed a call to our "delete record" tool, we ran it, then the response was refused**

How is that order even possible? And how do we avoid it next time?

**Answer:** On Claude Platform, safety classifiers check a response while it streams, so a refusal can land after a tool call has already come through. Your code acted on partial output, and the stop reason, which arrives only at the end of the stream, hadn't reached you yet.

Hold any tool that changes something until you have the stop reason. In the Messages API it appears on the `message_delta` event, just before `message_stop`. A value of `"refusal"` means the response was stopped, so leave the delete unexecuted in that case.